"Zero manual steps" is the stated goal for the deployment repository of a tide-forecast app for surfers. The plan has a CI job grant itself administrator rights over the Claude organization and then configure everything else.

Claude Platform requires a person for that first step. With Workload Identity Federation (WIF), a workload gets admin access through a federation rule with `oauth_scope: org:admin` that targets a service account whose `organization_role` is `admin`. Someone must create that rule in the Claude Console, because granting organization-admin access is a deliberate human action that automation can't bootstrap for itself. The setup happens once for each organization.

One rule is enough. The single trusted workload behind it can then manage federation issuers and every workspace-scoped federation rule through the Admin API. Its federated token acts as a service account, and it cannot perform every WIF operation.